In Go, `ctx` is the link between a tool's own OpenTelemetry spans and the Anthropic SDK's tool span. The tool runner passes `ctx` to your tool, and spans that the tool creates should be started from it so that they nest under the tool span. For nesting problems in any SDK language, two other checks apply. Make the SDK call from inside one of your own spans, so that SDK spans sit under yours, and verify that the tracer provider is set up and registered properly.